User profile IDs are one of the cases that call for linked cloud accounts on Claude Platform. A linked cloud account is an AWS account, Google Cloud project, or Azure subscription that your organization has proved to Anthropic that it administers. The user profile case names two platforms: Amazon Bedrock and Claude Models on Google Cloud (Google managed). A developer who sends the IDs from either one should link the account that Claude is used in.